**Does the ip-legal cease-desist skill watch for anything special with domain names or unregistered marks? And what if the dispute is outside the US?**

Yes on both counts. The cease-desist skill, part of the ip-legal plugin in Anthropic's claude-for-legal repository, lists three jurisdiction-specific hooks for US matters. Domain matters point to Anti-Cybersquatting, 15 U.S.C. §1125(d). Unregistered marks point to §43(a). Pre-registration timing points to §504(c).

For a non-US matter, the skill names no equivalent statutes in this rule. It tells Claude to flag the forum and to note that the draft of the cease-and-desist letter may need foreign associate review.